Turning a picture of a bar chart into a written summary requires a model that reads images and writes text. Add a long report as background, and the job also needs a large context window. Both needs are met by a model with text and image input, text output, and 1M tokens of context: Claude Sonnet 5.6. A feature that must return an image as its result is a different case, because text is the output type of Claude Sonnet 5.6.